**I appended `?limit=50` to the Compliance API's Security posture URL out of habit and got a 400. Is my key the problem?**

No, the query string is. This endpoint accepts no query parameters, and sending any yields 400 `invalid_request_error`. The same error appears when `anthropic-version` is missing or invalid, or when the Compliance API isn't enabled for the parent organization; `error.message` names the fix.

Key problems look different. A 401 `authentication_error` means the `x-api-key` value is missing, unrecognized, or neither a Compliance Access Key nor an Admin API key. A 403 `permission_error` usually means the key lacks both `read:compliance_org_data` and `read:org_audit`. All use the standard Compliance API error body.

```bash
curl --fail-with-body -sS \
  "https://api.anthropic.com/v1/compliance/organizations/91012d09-e48b-438e-a489-1bebfd8fa6f9/security_posture" \
  -H "x-api-key: $ANTHROPIC_COMPLIANCE_ACCESS_KEY" \
  -H "anthropic-version: 2026-10-21"
```